At a media company, the finance controller has agreed to spend a set amount with Google Cloud, and part of it is still unused. An engineering team now plans to build on Claude. He has two questions: whether another vendor invoice will land on his desk, and whether the new spending counts toward the amount already committed.

For Claude Models on Google Cloud (Anthropic managed), billing is through a single Google Cloud invoice, even though Anthropic operates the service. Claude usage also draws down the customer's existing Google Cloud commitment, an arrangement that Anthropic calls commitment retirement. The team's Claude usage therefore appears on the Google Cloud invoice and reduces the remaining commitment. Anthropic described these terms on October 22, 2026, when it announced that the offering was generally available. Customers with an existing discount should contact their Anthropic or Google Cloud account executive before starting.